**When someone else publishes a version of your Terraform-managed skill**

A skill managed through the `anthropic_skill` resource can gain a version from outside Terraform. If you apply afterward, the Anthropic Terraform provider publishes another version made of the files that your `file` blocks declare. You get no file-level view of the other person's edits in the plan. What the plan does give you is a proposal to republish and a warning that reads "Skill changed outside Terraform".